# Troubleshooting: "allows any option at its *" below the Claude Code startup banner

**Symptom.** An interactive Claude Code session starts, and a row like this appears under the banner:

```text
⚠ Allow rule Bash(git -C * status *) allows any option at its * · use an exact value
```

**Meaning.** The row is the short form of the "has a wildcard before the rest of the command" warning. It names a `Bash` allow rule, a permission rule that approves commands without a prompt, whose `*` precedes the subcommand. The full text of the warning goes to the debug log.

**Find the rule.** Run `/permissions` in the session and select the rule to see where it is defined.

**Fix a rule you own.** Two rewrites work:

1. Substitute the exact value you mean for the early wildcard. `Bash(git * main)` becomes `Bash(git checkout main)`.
2. Keep wildcards only after the subcommand. `Bash(git -C * status *)` becomes `Bash(git status *)`. Add a separate rule for every subcommand you want to allow.

**Escalate a rule you don't own.** If the details in `/permissions` read `From enterprise managed settings`, the rule comes from managed settings and you can't clear the warning yourself. The full warning shows `managed policy settings` in its parentheses for such a rule. Forward it to whoever maintains your managed settings.

**If you see something different.** Check your version. Before v2.1.305, an interactive session printed the full warning on stderr and showed no row. Before v2.1.246, Claude Code accepted these rules with no warning at all.